**Going from one mounted repository to several**

A session that mounts one GitHub repository can be written to mount more, with no separate API call. In Claude Managed Agents (beta), you add another object of type `github_repository` for every extra repository when you create the session. The Python entry for a second repository looks like this:

```python
{
    "type": "github_repository",
    "url": "https://github.com/org/backend",
    "mount_path": "/workspace/backend",
    "authorization_token": "ghp_your_github_token",
}
```

It goes into the session's `resources` array, which C# and Go call `Resources`.